A graduate student writing about how executives frame AI wants a founder who treats it as ordinary daily practice rather than a side project. She needs an exact quotation and the reasoning behind it.

Adam Driussi, Co-founder and CEO of Quantium, supplies one in Anthropic's case study on the company's use of Claude. Driussi said Quantium had been using AI to get real value out of data for over two decades. When generative AI arrived, he said, the company recognized that it would completely reshape how businesses operate and make decisions, and for that reason it embedded AI into every role. His summary: "It's not a separate initiative; it's how we work." He added that this hands-on experience lets Quantium share practical insights from its own transformation with clients instead of theorizing about AI.